Say an administrator wants a federated team to use Claude Haiku 4.5 and Claude Sonnet 5 through the `bedrock-mantle` endpoint and no other Claude model. The restriction is expressed through model ARNs: the team's IAM role receives the inference action on the ARNs of those two models alone. In Claude in Amazon Bedrock, that action is `bedrock-mantle:CreateInference`, and it belongs in the permissions policy of the IAM assumed role that the developers take on after signing in.